**`CLAUDE_CODE_DISABLE_BACKGROUND_TASKS`**

The environment variable `CLAUDE_CODE_DISABLE_BACKGROUND_TASKS` turns off all background task functionality in Claude Code. Its scope includes auto-backgrounding as well as the Ctrl+B shortcut, the key combination that moves running foreground tasks to the background. The variable was added in Claude Code 2.1.4, which was released on January 11, 2026.

```
CLAUDE_CODE_DISABLE_BACKGROUND_TASKS
```